**Are events copied into the transparency log after they show up on the Activity Feed?**

*I assumed the feed comes first and a background job logs events later.*

The order is the reverse. Once an Access Transparency event becomes eligible to appear on your Activity Feed, Anthropic appends it to your organization's transparency log (beta, in the Claude Compliance API), and only afterwards serves it on the feed.

What gets appended is called a leaf: a deterministic serialization of the event's documented fields. One consequence of writing the log first is that an entry may briefly be visible there before the matching event reaches your feed. Such a gap is not a discrepancy.